**Q: I'm writing my first Claude Code mod, and I can't find a list of what I'm allowed to hook into. Where is everything documented?**

A mod's events, mods API methods, and props are all documented in one type declarations file: `mods/types/claude-code.d.ts` in the `anthropics/claude-code` repository on GitHub. Each entry has a comment above it explaining what that event, method, or prop does.

Watch the version, though. The GitHub copy may describe a Claude Code release that is newer or older than the one on your machine. Claude Code also writes a copy of the declarations into your mod's directory, and that copy matches your installed version, so search it when you need the declarations for the build you actually run.